On Monday morning, a follow-up-email tool for car dealerships starts sending each dealer's ID with its Claude API requests. By lunch the developer pulls three months of usage to confirm it worked, and the query times out.

Both the timing and the range work against this check. The IDs are user profile IDs, and the report comes from the Usage and Cost Analytics API, which is in beta. Its data typically appears within 4 hours and can take up to 24 hours, so the morning's traffic may be missing. A long range can time out, and it also counts requests from before the IDs were sent.

Wait for the data, then call the usage endpoint with `group_by[]=user_profile_id`, `limit=1000`, no `time_bucket_width`, and a short, recent range such as one day. Page through the whole report and compare the `null` row's `requests` with the total.